**My managed identity has a client ID and a principal ID and I keep mixing them up. Which goes where when connecting AKS to the Claude API?**

Entra Workload Identity on Azure Kubernetes Service (AKS) uses a user-assigned managed identity, and you need both values. The Client ID belongs in the Kubernetes service account annotation and reaches the pod as `AZURE_CLIENT_ID`. The Object (principal) ID shows up as the token's `oid` claim, which is what your Anthropic federation rule matches.

```bash
az identity create \
  --resource-group <RESOURCE_GROUP> \
  --name claude-inference-identity \
  --location <LOCATION>

IDENTITY_CLIENT_ID=$(az identity show \
  --resource-group <RESOURCE_GROUP> \
  --name claude-inference-identity \
  --query clientId -o tsv)

IDENTITY_OBJECT_ID=$(az identity show \
  --resource-group <RESOURCE_GROUP> \
  --name claude-inference-identity \
  --query principalId -o tsv)
```

So `clientId` is for Kubernetes and `principalId` is for the rule's `oid`.